**Q: Claude Enterprise customer, want MCP tunnels. Who do I contact?**

Your Anthropic account team. MCP tunnels are available in Claude Enterprise, and asking the account team is how an organization gets access. The Claude Enterprise version is for your organization's members who work in claude.ai, and it gives Claude a path to a private Model Context Protocol (MCP) server inside your network.

The research preview request is a separate route that belongs to Claude Platform, where tunnels serve apps and agents built with the Messages API or Managed Agents. You'd need that as well only if you also want to use the server there.